**Does a hand-written HTTP call need a new auth header for `2026-10-21`?**

A request built without an SDK can keep its key header, because the Claude API accepts an API key in `X-Api-Key` or in `Authorization`. This call is valid on the new version:

```bash
curl https://api.anthropic.com/v1/messages \
  -H "x-api-key: $ANTHROPIC_API_KEY" \
  -H "anthropic-version: 2026-10-21" \
  -H "content-type: application/json" \
  -d '{
    "model": "claude-opus-5-6",
    "max_tokens": 1024,
    "messages": [{"role": "user", "content": "Hello, Claude"}]
  }'
```

What differs after migration is the header chosen by the Anthropic SDKs and the `ant` CLI. For API version `2026-10-21` they stop using `X-Api-Key` (Foundry clients aside) and send `Authorization: Bearer <key>`.